During code review, Halima flags a colleague's log lines. She remembers being told that printing to the console breaks a server that supplies tools to an AI application, and this Ruby service prints plenty. The colleague points out that their service is reached over HTTP, and asks whether the rule still holds.

It does not. For Model Context Protocol (MCP) servers, the logging rule depends on how the server communicates. An HTTP-based MCP server can safely log to standard output (stdout), because that output doesn't interfere with HTTP responses. The ban covers STDIO-based MCP servers, which talk over standard input and output: there, anything written to stdout corrupts the JSON-RPC messages and breaks the server. In Ruby that rules out `puts` and `print` for STDIO servers. Halima can approve the HTTP service's logging as it is.